Part numbers in a watch-repair catalog program are tiny. A developer's close-up routine stretches whatever rectangle is requested until it fills the normal capture size, so narrow columns come back smeared sideways.

The member tool involved is `zoom`, part of the Claude API's computer use toolset, `computer_toolset_20260801`, which Claude Opus 5.5 supports. The application, not the API, produces the image. When a call arrives with `region: [x0, y0, x1, y1]`, the handler should do three things:

1. Capture only that area of the display at full resolution.
2. Scale the result to fit within the application's usual screenshot dimensions.
3. Preserve the aspect ratio while scaling.

An image made this way lets Claude Opus 5.5 read small text or dense UI that a downscaled full screenshot leaves illegible: sidebar file names, tab titles, status-bar text, line numbers and button labels.